**Q: How do I switch on effort control in the Claude Messages API, and what happens if I don't send anything?**

There's nothing to switch on, since effort is always on in the Messages API for models that support it. You pick a level by putting `effort` inside `output_config` on the request, and that level controls how many tokens Claude spends responding. In the Python SDK:

```python
import anthropic

client = anthropic.Anthropic()

response = client.messages.create(
    model="claude-opus-5-6",
    max_tokens=4096,
    messages=[{"role": "user", "content": "Explain how database indexes work"}],
    output_config={"effort": "medium"},
)
```

Leave the value out and the request runs at the model's default effort level. That default varies by model.